A swipe to the right from the iPhone Home Screen or Lock Screen opens Today View, and quick-access buttons for Claude can live there. The procedure matches the Home Screen one. After a touch and hold on a widget or empty area, the taps are Edit, Add Widget, a search for Claude, Add Widget once more, and Done. This adds the Claude widget, a Claude for iOS feature for iOS 18 or later that starts chats, dictation and photo sharing, all of which count toward the user's usage limit.